**"Do not write the rating" in a Claude Cowork review prompt**

The instruction "do not write the rating" tells Claude where its job ends when Claude Cowork drafts a performance review. With that line in the prompt, the draft gathers and organizes the evidence about an engineer's work and then stops. The rating remains the manager's call. It pairs with "Flag where I need to add my own judgment," which asks Cowork to mark the places that need the manager's input.